The `unit-economics` skill in Anthropic's private-equity plugin (anthropics/financial-services) lists four revenue quality metrics in addition to the annual recurring revenue (ARR) bridge. ARR by cohort is a vintage analysis of how each annual cohort retains and grows. Revenue concentration is the top 10/20/50 customers as a percentage of total. Revenue by type separates recurring, non-recurring and professional services revenue. Contract structure covers the distribution of annual contract value (ACV), the multi-year percentage and the auto-renewal percentage.